**Pre-finalization checks in applying-brand-guidelines**

Under "Before Finalizing", the `applying-brand-guidelines` example skill in Anthropic's claude-cookbooks repository has Claude confirm six things about a document:

1. The logo is properly placed and sized.
2. All colors match the brand palette exactly.
3. Fonts are consistent throughout.
4. There are no typos or grammatical errors.
5. Data is accurately presented.
6. A professional tone is maintained.